`ephemeral = true` is the setting to put on Terraform variables that supply write-only arguments of the Anthropic Terraform provider. Write-only arguments, whose names end in `_wo`, carry secrets, such as those for vault credentials and a deployment's GitHub repository.

```hcl
ephemeral = true
```

The setting matters because a saved plan records the value of every variable that isn't ephemeral.